One case in a QA lead's Claude Code plugin suite passes on Monday and fails on Tuesday. He has been rerunning the suite by hand and tallying results in a spreadsheet, and he also wants to try it against a different model.

`claude plugin eval` (Claude Code v2.1.269 or later) repeats cases itself. A case's `runs` field sets the number of runs per arm, an arm being one side of the comparison, with the plugin or without it. The default is `3` and the range is 1 to 50.

```markdown
---
runs: 10
---
Triage this failing test report.
```

The `model` field picks the model for the agent under test and defaults to the child session's default. On the command line, `--runs` overrides `runs` and `--model` overrides `model`. Each run is a real model call that counts against plan usage or the API bill.